The setup component of a Claude Enterprise MCP tunnel holds on to any certificate authority (CA) already present in its Kubernetes namespace. This matters if the namespace belonged to a removed install, where `kubectl create namespace` reports `AlreadyExists`. List the Secrets:

```bash
kubectl -n mcp-tunnel get secrets
```

With nothing left from the old install, the error is harmless. Otherwise, choose another install name, store the connect token again under it, and delete the `tunnel-connect` Secret if the step created one in the old namespace.